Sub-bullets and secondary text on a slide may be set smaller than primary bullets, but only if every box treats them the same way. Apart from that exception, text boxes of equal rank share one font size. Section headers match one another, label boxes do too, bullets in the left and right columns agree, "Scope Rationale" pairs with "Definition", and "Segments Excluded" pairs with "Segments Included". This is the cross-box font consistency rule in the formatting standards of the Pitch Agent plugin's pitch-deck skill, from Anthropic's anthropics/financial-services repository.